MCP tunnel breach response on Claude Platform (research preview) is an ordered procedure for a suspected compromise of the tunnel token, the TLS keys or the proxy host:

1. Stop the tunnel stack.
2. Detach the upstream MCP servers, the servers behind the tunnel.
3. Archive the tunnel.
4. Contact Anthropic support.
5. Rotate downstream credentials.
6. Review logs before restoring service.

Claude Enterprise follows a different set of steps for a compromised tunnel.